**Covering both brand identity and product UI in Claude Design**

To get both brand identity and product UI patterns represented, Anthropic advises pairing brand designers with product designers. Together they create the organization in Claude Design, go through the onboarding flow, and supply brand assets, which can be codebases, slide decks, or other design references. Their last task is confirming that what Claude generates is consistent with the brand. The result of this work is the organization's design system in Claude Design.